**A slow custom tool finished, I sent the result, and `BadRequestError` killed my whole Python script mid-workflow. Is my Managed Agents session broken?**

A refusal like that need not stop your client. In Managed Agents (beta), the server can reject a `user.custom_tool_result` with a 400 when it arrives after the server archived the thread that made the call. A thread is one agent's context-isolated event stream within the session. A loop following dynamic workflow runs catches the error around the send, logs it and goes on reading the stream:

```python
try:
    client.beta.sessions.events.send(
        session.id,
        events=[{
            "type": "user.custom_tool_result",
            "custom_tool_use_id": event.id,
            "content": [{"type": "text", "text": result}],
        }],
    )
except anthropic.BadRequestError as error:
    print(f"Answer to {event.name} refused: {error.message}")
```

Here `event` is the `agent.custom_tool_use` event, and `result` is your tool's text.